Displaying an agent's words mid-task asks little of the application: show the text that Claude supplied as tool input in the UI, then answer the call with a brief acknowledgement. For a long, asynchronous Claude Fable 5 agent, that text travels in a single mandatory string parameter, `message`. The tool built this way is `send_to_user`, defined as follows:

```json
{
  "name": "send_to_user",
  "description": "Display a message directly to the user. Use this for progress updates, partial results, or content the user must see exactly as written before the task finishes.",
  "input_schema": {
    "type": "object",
    "properties": {
      "message": {
        "type": "string",
        "description": "The content to display to the user."
      }
    },
    "required": ["message"]
  }
}
```